A systems administrator at a small fabricator runs NetSuite, and her account lacks an extra field that other companies have added to theirs. She wonders whether a report would simply stop when it cannot find that field. Anthropic's Claude for Manufacturing plugin answers in its shared file, "Absent is not zero, and stale is not current": customers add their own fields, and a missing one is not a failure. The guidance singles out NetSuite as heavily customised per account. Its skills are told never to hard-fail, meaning stop outright, on a custom field that is not present. They are to fall back and report what could not be read. For the administrator, the intended result is a report built from the data her account holds, with the unread field named.